The root-cause-capa skill in Claude for Manufacturing tells Claude which template to use when drafting an 8D, the eight-discipline problem-solving report. The answer is the plant's or the customer's own template, captured during `onboarding`, the plugin's setup skill that a user starts by saying "set us up". The skill's reasoning is that the 8D goes to a customer against a contractual format, a format that many customers, especially in automotive and aerospace, require by contract.